A C++ programmer writing his first Zoom bot for Linux wants his code to continue only once authentication has succeeded. The Zoom plugin's Meeting SDK Linux reference (anthropics/knowledge-work-plugins) handles this with `AuthServiceEventListener`, which implements `IAuthServiceEvent` from `auth_service_interface.h`. It stores a completion callback, a function passed to the constructor, and calls it from `onAuthenticationReturn` when `ret == AUTHRET_SUCCESS`.

```cpp
#include "auth_service_interface.h"

class AuthServiceEventListener : public IAuthServiceEvent {
public:
    AuthServiceEventListener(void (*onComplete)()) 
        : onAuthComplete(onComplete) {}
    
    void onAuthenticationReturn(AuthResult ret) override {
        if (ret == AUTHRET_SUCCESS && onAuthComplete) {
            onAuthComplete();
        }
    }
    
    void onLoginReturnWithReason(LOGINSTATUS ret, IAccountInfo* info, LoginFailReason reason) override {}
    void onLogout() override {}
    void onZoomIdentityExpired() override {}
    void onZoomAuthIdentityExpired() override {}

private:
    void (*onAuthComplete)();
};
```

The four empty overrides stay because the reference says all pure virtual methods must be implemented. Signatures may vary by SDK version, so he checks the SDK headers.